Shares of a client's former employer have climbed until they dominate his account, and the rest of his mix no longer matches the plan he agreed to. His advisor needs to see how far things have moved and then write him a clear explanation, which she usually starts from a blank page.

The Portfolio rebalance review skill covers both steps. It belongs to the Claude for Financial Advisors plugin, Anthropic's bundle of connectors and advisor skills, in which each skill supports a specific moment such as explaining a drifted portfolio.

The skill flags drift and concentrated positions against the client's target allocation. It then creates a first-draft explanation that an advisor would otherwise write from scratch. She reviews that draft herself, since Anthropic keeps client communications and investment recommendations subject to human review and approval.